`workers_polling` is the liveness figure in the work queue statistics of a self-hosted Claude Managed Agents environment (beta). It counts the workers that have polled within the last 30 seconds, and it arrives in the response of `GET /v1/environments/{environment_id}/work/stats`. Use it to build liveness alerts for your workers. Java and PHP name it `workersPolling`, while C# and Go name it `WorkersPolling`.